**Failing turns in the Claude tab behind a proxy**

Turns that fail in the Claude tab of Claude Desktop on 3P with Microsoft Foundry can come from traffic being rejected on the way to the provider. Since version 19.39161.1, Manual mode sessions in that tab ask the inference provider to review shell commands, and an intermediary that refuses such requests can break the turn. The component to check is the organization's own proxy, which needs to forward every request without altering it.